"Can you reconstruct an incident?" is the last of six questions that Anthropic's "The enterprise guide to securing coding agents" suggests asking about a coding agent. The guide gives two reasons to care: compliance, and improving security over time. A good answer consists of session telemetry export, an audit API (which the guide marks as Enterprise) and named known gaps. It treats "Logs are available on request" as a weak answer.